Suppose one organization serves both your own team and people outside your business, and you are setting up Enterprise Frontier Safeguards (beta, Claude Platform). Your team's traffic should move to a separate **Internal use** organization, which the Verification Portal can create or link for you, leaving an irreversible link between the two either way. For the original mixed organization, select **Customer use**.